**Adding Synapse.org for a whole team in Claude**

*I'm the owner of our lab's Claude Team organization, and several postdocs have asked for Synapse access inside Claude. Where do I turn that on for everyone?*

As an Organization Owner on a Team or Enterprise plan, you add the Synapse.org connector from your organization's settings:

1. Go to Organization settings > Connectors.
2. Use the Add button to browse all available connectors.
3. Find Synapse.org and add it for your team.

Adding the connector does not change Synapse's own rules on data. Each project's access controls still govern what can be retrieved, and some data need approval from Synapse's governance team before anyone can access them.